Human agents have less time for complex issues when their queue is full of near-identical questions, and they might be slowed further when an answer is spread across multiple sources. A Claude support chatbot addresses both problems, because it handles many similar queries efficiently and quickly gathers, processes and merges information from very large knowledge bases. Anthropic labels these two indicators "high volume of repetitive queries" and "need for quick information synthesis."